**Decision guide: which Compliance API list endpoint to call**

Anthropic's Compliance API offers several list endpoints, and they differ in what they return, what scope they cover and how they sort. The question being asked determines the starting point.

**If you need compliance activities,** call `GET /v1/compliance/activities`. It lists them for the authenticated tenant.

**If you need to know which organizations exist,** call `GET /v1/compliance/organizations`, which lists the organizations under the parent organization. When the question is who belongs to one of them, use `GET /v1/compliance/organizations/{org_uuid}/users`, which lists that organization's current user members.

**If you need conversations,** call `GET /v1/compliance/apps/chats`. This endpoint returns chat metadata, and it has filtering capabilities for targeted compliance review. Sorting is chronological and ascending by the `order_by` key, with id as the tie-breaker.

**If you need projects,** call `GET /v1/compliance/apps/projects`. It lists project metadata with filtering and sorts in ascending time order by `created_at`. From there, `GET /v1/compliance/apps/projects/{project_id}` gets the details of one project, and `DELETE` on that same path deletes the project for compliance purposes.

**If you need local sessions,** call `GET /v1/compliance/apps/sessions/local`. It lists local sessions across the organizations that the key may read.

The chat and project lists both run from earlier to later. They differ in the sort field: chats follow the `order_by` key, while projects follow `created_at`.